The clinical-trial-protocol-skill in the anthropics/life-sciences repository carries a disclaimer about what it generates. According to that disclaimer, the tool provides a preliminary clinical study protocol based on NIH/FDA guidelines and similar trials. The disclaimer says the output does not constitute an official FDA or IRB determination or approval. It also says the output is not medical, legal or regulatory advice and gives no guarantee of regulatory or clinical success.